After moving a veterinary clinic's scheduling integration to a new host, an engineer finds that the connection out of the private network no longer establishes. During the move he pasted the credential from a chat message into the new environment by hand.

For MCP tunnels on Claude Platform (in research preview), that credential deserves suspicion. The `TUNNEL_TOKEN` used by cloudflared, the component that makes the outbound connection to the tunnel edge, is one of the common reasons a tunnel fails to connect. It can be wrong in three ways:

- The token is missing.
- The token has expired.
- The token was copied incorrectly.

He should read the cloudflared logs first, then confirm that `TUNNEL_TOKEN` is set on the new host, is still valid, and matches the original value exactly. If the token holds up, the other common cause is a firewall blocking outbound TCP/UDP on port 7844.